**I suspect a `success` from the xlsx skill's recalc script doesn't guarantee my numbers are correct. Am I being paranoid?**

Your suspicion matches what Anthropic's xlsx skill says. The skill, found in the anthropics/skills repository, warns that a successful run of `recalc.py` proves the formulas evaluate, not that they are right. A range that is off by one, or a reference pointing at the wrong row, produces a clean file with no errors and wrong numbers. The skill's advice to Claude is to write 2–3 formulas first and check that they pull the expected values before building out a whole grid.